A library consortium's reading-recommendation agent is written in Python. A helper function passes `betas` by hand on its Claude Managed Agents memory store calls, and an upgrade to Python SDK 0.116.0 is queued.

As of July 2, 2026, that release sent the `agent-memory-2026-07-22` beta header on all memory store calls instead of `managed-agents-2026-04-01`. The same held for TypeScript 0.110.0, Go 1.56.0, Java 2.48.0, Ruby 1.55.0, PHP 0.36.0, C# 12.35.0, and CLI 1.16.0.

Code that passes `betas` explicitly on those calls had to swap the value rather than add a second one, since sending both headers returns a `400` error on memory store endpoints. In the helper, the edit is:

```python
# before
betas = ["managed-agents-2026-04-01"]
# after
betas = ["agent-memory-2026-07-22"]
```